The Vanguard Advisor Tools connector for Claude returns detailed model portfolio data from Vanguard when there is a need to solve for a target portfolio. Its Claude marketplace listing names four kinds of information among what comes back: expense ratios, asset class, start date and portfolio characteristics. The listing introduces these with the word "including", so they are given as examples of the returned data.